`inference.credentials.exchange.expiry` (`CMA_INFERENCE__CREDENTIALS__EXCHANGE__EXPIRY`) tells a self-hosted Claude Managed Agents server where to read the lifetime of a model gateway token obtained from an OAuth token endpoint. It applies only with `inference.credentials.supplier: oauth_exchange`. The default, `expires_in`, means the earlier of the response's `expires_in` and the token's `exp` claim. The alternative, `jwt_exp`, means that only the `exp` claim counts.